**Running the same brand check every week**

A team might want new files in its assets folder audited every Friday at 2pm, with a summary posted to a Slack channel such as #brand-ops and the rules already written down. Two pieces make this work. When the audit's rules and grouping are correct, they are saved as a skill, which reduces the check to a single line. That skill is then set up as a scheduled task in Claude Cowork.